Ingrid, who builds internal tools for a shipping company, picked a specific model for a tricky parser rewrite in Claude Code and set a goal for the session. She closed her laptop before the goal was met. The next morning she planned to select the model again and re-enter the goal by hand.

Both are part of the state Claude Code saves with a session and restores when it loads the conversation from its transcript. With `claude --resume` or `claude --continue`, the session continues on the model it was using, apart from certain exception cases. A goal that was still active when the session ended carries over as well.

```bash
claude --continue
```

Fallback models are different: Claude Code doesn't restore `--fallback-model`, so Ingrid passes that flag again on this command if she launched with it.